**Web tasks requested in plain language in Claude Code**

Testing the login flow of an app at localhost:3000, checking from a homepage screenshot whether the hero banner is visible, and extracting all product prices from an e-commerce page can each be phrased as one plain request to Claude. So can filling out a contact form on example.com or summarizing the top 5 stories on news.ycombinator.com. These five tasks are the examples given in the Claude marketplace listing for Stagehand, the Claude Code browser automation plugin, whose method of use is asking Claude in plain language.